**I want people to stay on the current plugin build while CI checks new ones. Can I lock it for now and unlock it later?**

You can lock it, but not unlock it. The Claude Enterprise Plugins API calls this a pin. Send `POST /v1/organizations/plugins/{plugin_id}` with the version you want members to get, even when it is already the served one:

```json
{"served_version_id": "<the version's ID>"}
```

If the organization-owned plugin was already pinned, this request sets the pin through the API, whichever way it was set earlier. From then on, each upload is stored without being served. Because a plugin can never be unpinned, every later build you want members to receive has to be promoted by setting `served_version_id` to it.